A help-desk chatbot for a furniture store works all day after each morning deploy and has stopped answering by the next morning. The Python service builds its Claude client once at startup with a temporary token and keeps that client for good.

The token is a Claude Platform on AWS short-term API key, which lasts 12 hours at most. The Anthropic SDK does not refresh these keys automatically. When a token expires, the developer has to generate a new token and construct a new client:

```python
from token_generator_for_aws_external_anthropic import TokenGenerator
from anthropic import AnthropicAWS

def new_client():
    token = TokenGenerator(region="us-west-2").get_token()
    return AnthropicAWS(api_key=token, aws_region="us-west-2")
```

`AnthropicAWS` is the beta Python client. If the chatbot process can run `get_token()` itself, it already holds AWS credentials, and SigV4 request signing is usually simpler. Otherwise the credential-holding process supplies each fresh token and the chatbot rebuilds its client.